Running Claude through Amazon Bedrock, or through Claude Models on Google Cloud (Google managed), may mean that Anthropic's safeguards beta isn't an option there. The deciding factor is the company's agreement with Anthropic: if it includes a Business Associate Agreement (BAA), Enterprise Frontier Safeguards (EFS) is currently unavailable on both of those platforms.